**Why give a Claude API agent an `edit` tool at all when shell commands can already modify files?**

One solid reason is the staleness check. Suppose Claude reads a config file, a teammate then saves a change to it, and Claude next tries to write based on what it saw earlier. A dedicated `edit` tool can reject that write because the file changed since Claude last read it. Bash can't enforce this invariant: your harness, the code that handles Claude's tool calls, receives only an opaque command string from it. Promoting edits to their own tool gives the harness an action-specific hook with typed arguments, which is where the check can run.